**I'm new to this. Can I pass Claude's resumption token between my own services in an HTTP header, like a request ID?**

Avoid that if the header has a size limit. A resumption token from the Resumable Messages beta (header `resumption-2026-10-08`), which you send to continue a stopped turn, has no fixed length. It grows with the incomplete block, so a token that fits in a short test may not fit when the unfinished block is longer. The same warning covers database columns: don't store the token in any column or header that caps its size.

Size also matters when you send the token back. It counts toward the request size limit, so include it when you work out how large the resuming request will be.